Six months ago, a meditation app pinned its Anthropic SDK version and wrote a helper that returns a client and a model ID for Claude in Amazon Bedrock (`bedrock-mantle`). Now a developer wants to reuse the helper for an agent that assembles session scripts with tools.

Neither value carries over to Claude Managed Agents on Amazon Bedrock (beta). The SDK calls it through a different client from the `bedrock-mantle` one, and `bedrock-mantle` model IDs don't work with it. An agent's `model` takes an inference profile ID, such as `us.anthropic.claude-sonnet-5-5` in a US region.

No extra package is needed, because the same SDK packages include both clients. A new project installs the latest SDK version. This one already has the SDK, so the developer upgrades it with the package manager. In Python, the client is then:

```python
from anthropic import AnthropicBedrock

client = AnthropicBedrock()
```